Swapping tools or MCP servers while an agent is busy is not possible in the Claude Managed Agents beta; the developer interrupts the running session and then makes the change. An interrupt has a cost worth checking when async tools are in use. A session may report `running` only because the agent is waiting for a call, and interrupting it ends that work. The precondition behind all this is that `sessions.update()` edits `agent.tools` and `agent.mcp_servers` only on a session whose status is `idle`.